**My laptop lost its connection halfway through `terraform apply` with the Anthropic provider. The new resource isn't in my state, so it was never created, right?**

You can't conclude that. With the Anthropic Terraform provider, an object can exist even though Terraform state, the record of what Terraform manages, has no entry for it. Three situations can cause this gap during a create: a server error, a dropped connection, and an interrupted apply. Your case fits the dropped connection. An absent state entry tells you only that Terraform didn't record the object. Before you apply again, check whether the object exists, and import it if it does.